**Questions and answers: artifact sharing in the Compliance API feed**

These answers concern activity types returned by GET `/v1/compliance/activities`.

*What does Live sharing of a connector leave in the feed?*
When a member turns it on for one of their connectors (MCP servers) on an artifact, `claude_artifact_connector_share_created` is recorded. From then on, the calls that the member approved run with that member's access when other people view the artifact, as far as the organization's sharing settings allow. The results can be saved in the artifact.

*If no revocation is recorded, is the share still working?*
Not necessarily. `claude_artifact_connector_share_revoked` records a revocation, with the revoking person as actor, or the system when the sharing member turned out to have view access only. A share can also stop, for a time or for good, without that record. Examples include these cases:

- The artifact is deleted.
- The member removes the connector, or their account is removed.
- The member has not opened the artifact for a long time.
- The member no longer has direct access to the artifact.
- An administrator turns Live sharing off.

*External sharing is off for the organization. How was one artifact shared outside by link?*
Look for `claude_artifact_external_sharing_permission_updated`. It shows an organization admin allowing a single artifact to be shared that way while the organization-wide setting was off. The same type records the permission being revoked.

*Which type shows a file being sent to Google Drive?*
`claude_artifact_exported` does, for Claude Docs, Sheets and Slides files. It also covers exporting a Claude Docs document from its claude.ai page, saving a file from an artifact's page, and exports by Claude or an artifact's code through the Claude Docs connector. One export can produce more than one activity, and some exports by an artifact's code go unrecorded.